Functionality specific to one Claude Code plugin can be offered as a slash command that ships with the plugin and becomes available once the plugin is installed. The command's Markdown file goes in `plugin-name/commands/`, and the entry in `/help` is marked with the plugin's name, in the form "(plugin-name)". Anthropic's command-development skill, found in the plugin-dev plugin, refers to these as plugin commands.